A comics studio lets artists send finished pages to a proofreading agent, and the front-end developer wants a gallery of everything submitted. His plan is to discard the studio's own copies and fetch each page back from the agent's server when the gallery loads.

That plan fails on a self-hosted Claude Managed Agents server. Through the Files API, which is in preview there, clients can do four things with uploaded files: upload them, list them, read their metadata, and delete them. Downloading an upload is not possible.

So the gallery can use listing and metadata to show what the server holds, and deletion to remove a withdrawn page, but the pictures themselves have to come from copies that the studio keeps. Downloads exist for a different kind of file: those that an agent writes under `/mnt/session/outputs` in its sandbox.